An idea that travels from its originator to a product manager, a designer and finally an engineer loses its essence and takes weeks to ship, by one founder's account of how his team used to work. With Claude Code, he said, whoever understands the problem can ship a pull request and call on designers and engineers for the parts that need their expertise. He named the old pattern "the broken telephone problem." The founder was Heidi's co-founder and CEO, Dr. Thomas Kelly, quoted in the August 20, 2026 article "The Claude Code guide for startups."